**Fetching the next page of project tag keys**

To continue past the first page of an organization's project tag keys in the Claude Admin API, take the `next_page` cursor from the last response and send it with the next call to `GET /v1/organizations/apps/project_tag_keys`. Keep `include_archived` unchanged between the two calls: switching it, for example from `true` to `false`, produces a `400` error. The query parameter that carries the cursor is `page`, a string with a maximum length of 1024. List Project Tag Keys is a beta endpoint for eligible Claude Enterprise organizations.